Data handling for multiagent orchestration in Claude Managed Agents (beta) lists two statuses, both "Not eligible". HIPAA ineligibility applies to all Managed Agents sub-features. Zero data retention (ZDR) ineligibility has one exception: self-hosted Managed Agents under Legacy ZDR. Sessions are stateful resources, so their transcripts persist until you delete them. The applicable endpoints are `/v1/agents`, `/v1/sessions` and `/v1/environments`.